A closed connection from `git`, or an `Authorization error`, can appear in a Claude Cowork task with no explanation attached. When `github.com` is download-only, both come from Cowork's block. The closed connection shows up on fetch and on push when the repository uses an SSH remote such as `git@github.com:`, and the fix for cloning or fetching is the matching `https://github.com/` URL. The `Authorization error` is what Git LFS reports when it's blocked.